A patent-comparison tool shows users a gauge of how much room remains for more documents. The gauge multiplies tokens by 0.75 to get words, and since the move to Claude Opus 5.6 it promises space that is not there.

The ratio changed with the tokenizer, the component that splits text into tokens. Claude's current tokenizer, introduced with Claude Opus 4.7, fits roughly 555k words, or 2.5M Unicode characters, into 1M tokens. Models before it fit about 750k words in the same count, which is where the 0.75 came from.

For Claude Opus 5.6 and its 1M-token context window, the developer resets the gauge to about 555k words, or counts characters against 2.5M. For a 200k-token window, the rough equivalent is 150k words. All of these figures are approximations.